Claude Opus 5.5 ranked first of the eight models that trading firm Optiver tested on its market-data evaluation, which asks which trade-message feeds are worth combining. During the task, Opus 5.5 noticed that its first calculation produced an unusually regular pattern. It checked the original nanosecond timestamps, found that they had been rounded, and reran the comparison at full precision. Opus 5.5 earned 96.3% of available marks against 93.2% for Claude Opus 5 and used 39% fewer output tokens.